Ken writes a newsletter about consumer software and found two dates for the same set of Anthropic privacy changes: September 28 and October 8, 2025. He suspected a typo and wanted the right one before publishing.

October 8, 2025 is the date on which those changes took effect. Anthropic first announced Privacy Policy changes on model training, data retention and technical information with an effective date of September 28, 2025. A further update, effective October 8, 2025, moved that effective date from September 28 to October 8. The same update made one other minor change: it clarified language in Section 10 of the Privacy Policy about how Anthropic communicates with users and promotes its Services. Ken can find both entries in the Anthropic Privacy Center article "Updates to our Privacy Policy".